**LLM-based grading of legal summaries**

LLM-based grading is an evaluation method in which a large language model (LLM) such as Claude assesses the quality of generated summaries against a scoring rubric. In a legal summarization project on the Claude API, the rubric can be tailored to the project's specific needs. Key factors it can assess include accuracy, completeness and coherence. The method is one candidate for an empirical evaluation of a summarization prompt, alongside ROUGE, BLEU, contextual embedding similarity and human evaluation.